Sasha supports a mixed fleet of Macs and Windows workstations at an engineering firm, and she is deciding where the sign-in settings for the firm's Claude apps gateway should live. She would like to reuse the management channels she already operates.

Claude Code honors `forceLoginGatewayUrl`, `gatewayInternalNetworks`, and the `"gateway"` value of `forceLoginMethod` from a managed source on the machine. Four sources qualify: the `managed-settings.json` file, the macOS plist, the Windows HKLM registry, or a policy helper.

Sasha can therefore place the keys in the plist on her Macs and in the HKLM registry on her Windows machines. Where Group Policy on Windows or a configuration profile on macOS delivers settings, Claude Code ignores most keys in `managed-settings.json` by default, so the keys belong in that policy or profile too. She keeps deploying the file, since on Windows Claude Code can use it when it can't read the registry.